Among a florist's overnight inquiries is an email pressing her to transfer money today. She checks her morning report for a drafted reply and finds none.

The speed-to-lead skill in Anthropic's Small Business plugin gives its digest, the report for scheduled runs, a section for messages that are held with no reply draft. The owner is told to verify each by a channel already on file:

```
⚑ <n> held, no draft
   - <name> — <what the message asked for> → verify by <channel on file>
```

The skill's made-up worked example is similar to the florist's case. A sender shown as "Terrance Bell" asks the owner to pay a deposit to a new account today, and the sending domain is one letter off. The digest notes the mismatch and tells the owner to verify by the phone number on file.